**Briefing: the Writing Skills plugin**

Writing Skills is a plugin listed in the Claude marketplace at claude.com/marketplace/plugins/writing-skills. Its subject is writing style, and it is intended for AI agents.

**What it provides.** The marketplace listing describes the plugin as "16 production writing-style skills for AI agents." Each part of that phrase carries a piece of information: the count is 16, the topic is writing style, the intended users are AI agents, and "production" is the listing's own word for the skills.

**How it is delivered.** The skills come as SKILL.md files, which the listing calls portable.

**How the 16 skills divide.** There are two groups:

- 9 measurable frameworks
- 7 character voices

The frameworks form the larger group, outnumbering the character voices by two, and the two groups together account for all 16 skills.

**Which frameworks are named.** In its short description, the Writing Skills listing follows the phrase "9 measurable frameworks" with five names in parentheses:

1. plain language
2. ASD-STE100
3. AP journalism
4. GOV.UK
5. Orwell's rules

These five names belong to the framework group. None of them is given as a character voice.